**`PATCH`, `PUT` and `DELETE` on a BigQuery dataset**

`PATCH`, `PUT` and `DELETE` all apply to a single BigQuery dataset path, where `{p}` is the project and `{d}` the dataset. According to the bigquery-api skill in Anthropic's claude-tag-plugins repository, `PATCH` is a partial update and should send only the fields being changed. `PUT` is a full replace. `DELETE` deletes the dataset, and the parameter `deleteContents=true` drops its tables too.

```
PATCH  /projects/{p}/datasets/{d}
PUT    /projects/{p}/datasets/{d}
DELETE /projects/{p}/datasets/{d}
```